"Is there anything left to squeeze out?" The founder of a sailing-forecast briefing app should not have to ask. Her contractor has just finished `/claude-api hillclimb`, iterating on the Claude API app against a fixed eval, and the draft report stops at the final score.

A complete report lists what to try next without being prompted, and it names concrete levers. Entries have this level of detail: `effort=medium` looked promising on latency but the prompt was not re-tuned for it; the `summarize` tool description is still vague; the judge, the model that grades eval outputs, could move to `claude-sonnet-5-6`. The list also includes anything that seemed to need a bigger change than the target allowed, such as splitting the briefing into separate wind and tide steps when only prompt edits were in scope.